**Database Integration (Stateful Bots), Zoom plugin**

"Database Integration (Stateful Bots)" is an example document in the team-chat skill of the Zoom plugin, a partner-built Claude plugin in the GitHub repository anthropics/knowledge-work-plugins. Its advice concerns when a bot should store state, meaning data that the bot keeps rather than discards. The document lists three needs that call for it: multi-step workflows, approvals, and linking Zoom users to internal system users. The file is `partner-built/zoom-plugin/skills/team-chat/examples/database-integration.md`.